**Part of our long-term loan comes due in nine months. I believe that part should move to current liabilities at close. Does Anthropic's financial-statements skill say the same?**

It does. The first reclassification listed in the skill, from the finance plugin in the knowledge-work-plugins repository, moves long-term debt maturing within 12 months to current, and nine months falls inside that window. Two other reclassifications follow it. Contra account netting nets allowances against gross receivables and accumulated depreciation against gross assets. Intercompany elimination removes intercompany balances and transactions in consolidation. The skill asks that qualified financial professionals review all statements before they are used in reporting or filings.